**Q: What kinds of things can the claude-for-legal license review look at, and how does it know which one I mean?**

The `oss-review` skill in Anthropic's `ip-legal` plugin works with three scopes. One is a dependency list, such as `package.json`, `requirements.txt`, `go.mod`, `Gemfile`, `Cargo.toml`, `pom.xml`, or an SBOM (software bill of materials). Another is a single library. The third is outbound code, which means code the team is preparing to open-source. The skill instructs Claude to settle the scope early in the review. When the user has passed a path, Claude infers the scope from the file, so `/ip-legal:oss-review ~/code/my-project/package.json` is read as a dependency list. Otherwise Claude asks what is being reviewed.